**Keeping a Sentry triage agent read-only**

Two settings bound what a Claude Managed Agent can do in Sentry: the OAuth grant and the set of enabled tools. Storing the token in a vault adds no further limit. To stay read-only, the user approves just **Inspect Issues & Events** and **Seer** on Sentry's consent screen, and the agent's `mcp_toolset` enables four tools and fails closed, meaning any tool Sentry introduces afterward stays out of the agent's view. This is the configuration of the Sentry triage quickstart in Anthropic's claude-quickstarts repository.